Among the current Claude models that sit beside Claude Sonnet 5.6, all offer 1M context and 128K max output, so other traits guide the choice. The lowest price, from $0.10 input and $0.50 output per million tokens, belongs to Claude Haiku 5.5 (adaptive thinking, default `effort` `medium`, June 2026 knowledge cutoff). An October 2026 cutoff at $4 / $20 points to Claude Opus 5.6 (adaptive thinking always on, `medium`). A `high` default with always-on adaptive thinking, a June 2026 cutoff and $8 / $40 pricing describes Claude Fable 5.2.